An agent built on one of Claude's latest models may go from one tool call directly to its next step without describing what just happened. That follows from these models being less verbose than previous ones. If you would prefer to see more of the work, ask for a summary in the prompt with wording such as "After completing a task that involves tool use, provide a quick summary of the work you've done."